Reading a property such as `$ticket->summary` only makes sense if you really hold a `Ticket`, and with structured outputs in the Claude PHP SDK that depends on whether Claude's JSON was parsed. Success produces your typed model instance. Failure produces `null`, or an array describing an error. An `instanceof` guard separates these cases, and the value it should guard is the return of `$message->parsedOutput()`.

```php
// request used outputConfig: ['format' => Ticket::class]
$ticket = $message->parsedOutput();
if ($ticket instanceof Ticket) {
    echo $ticket->summary;
}
```